**I've been mapping a null `amount` to "unlimited" everywhere in our Claude Enterprise spend tooling. Safe?**

Only on one kind of row. The Spend Limits API makes `amount` nullable, and its meaning depends on where you read it.

On a member's effective row, which holds the limit that actually applies to them and comes from `GET /v1/organizations/spend_limits/effective`, `null` means unlimited: no spend limit at all. On that same row, `"0"` means the member can't use Claude beyond the usage included in their plan.

On a configured row, returned by `GET /v1/organizations/spend_limits/{id}`, `null` says only that no numeric limit is set. It doesn't reveal whether the member is unlimited or restricted to included usage. To tell those cases apart, look up the member's effective row.